**Q: I found both `tau-bench` and `tau2-bench` from Sierra. I assume `tau2-bench` is the one to clone, correct?**

Correct. The maintained repository for τ-bench, Sierra's open-source benchmark for agentic tool use, is `sierra-research/tau2-bench`. Sierra marks the original `tau-bench` repo as outdated. The numbering can be confusing: according to the τ-bench setup guide in Anthropic's anthropics/cwc-workshops repository, cloning `tau2-bench` gets you the current τ³ task set with fixed airline/retail domains, while the command-line tool is still called `tau2`. So the repo name and the CLI both carry a 2 even though the tasks are the τ³ set.

```bash
git clone https://github.com/sierra-research/tau2-bench
```